# Change request: a workspace-wide guest policy for Claude Tag

**Summary.** Set the Claude Tag guest policy to `restrict` once, on the Slack workspace, instead of on each channel. The guest policy controls what Claude does while a Slack guest is present. Under `restrict`, Claude doesn't answer while a guest is in a channel.

**Tooling.** The change uses the Anthropic Python SDK and the Claude Tag API, which is in beta and limited to Claude Enterprise organizations.

**Implementation.** The workspace is addressed by its `slws_` ID, which List Slack Workspaces returns.

```python
import anthropic

client = anthropic.Anthropic()

workspace = client.beta.organization.claude_tag.slack_workspaces.update(
    "slws_011CZkZnWa7xPc3uJfZe5LgT",
    settings={"guest_policy": {"type": "restrict"}},
)

print(workspace.settings.guest_policy)
```

**Reach.** A workspace setting applies in every channel that doesn't set its own value, so a channel that stores its own guest policy keeps it. Instructions are the only exception to that pattern, since a channel adds its instructions to the workspace's. This request doesn't send instructions.

**Risk.** Changing a workspace's guest policy can end Claude's running sessions in the channels that inherit it. A guest policy change made directly on a channel carries the same risk for that channel.

**Backing out.** Leaving `guest_policy` out of a later request won't undo the change, because an omitted setting keeps its value. To have the workspace inherit the policy again, send `None` (`null` in JSON) for it. Clearing `restrict` can let Claude answer while a guest is in a channel, and it is another guest policy change that can end running sessions.